**Workspace membership resources under `terraform destroy`**

`anthropic_workspace_member` covers a user's place in a workspace, and destroying it with the Anthropic Terraform provider takes that user out of the workspace. `anthropic_workspace_service_account` does the same for a service account, with one exception. When the workspace is the organization's default workspace, destroy doesn't remove the account and merely returns its role to `workspace_user`. If a resource has deletion protection on, destroy stops with an error instead.